**Why a Claude Code command may be missing for you**

A person on an Enterprise plan who looks for `/upgrade` in Claude Code will not see it, because that command is not shown on Enterprise plans. This is one case of a general rule: the set of commands is not the same for everyone. If a colleague has a command that you lack, a difference in platform, plan or environment can explain it, since those three factors govern command availability.